**Anthropic fills in `source.client` from its own checks, so I can treat it as proof of the device. Correct?**

That belief is mistaken. In Inference hooks (Claude Enterprise only), each frame posted to your AI security server has a `source` object with `application`, the Claude product, and `client`, the kind of app. Either value can depend on what the app says about itself, and Anthropic does not verify what the app reports.

Use the two fields as advisory routing metadata. They are not a trust boundary. A value such as `"desktop"` or `claude-code` can be one input to your policy, but a security-critical allow or deny decision should never rest on `source.application` or `source.client` alone.